# How to Move a Claude API Telemetry Destination to a New Host

A telemetry destination is the OTLP/HTTP endpoint that receives an organization's OpenTelemetry spans from the Claude API. To point one at a different collector, use the beta endpoint `POST /v1/organizations/telemetry_destinations/{destination_id}`, where `destination_id` is the destination's `tdst_...` ID.

1. **Set `endpoint_url`.** This is the new base URL of the OTLP/HTTP endpoint. It can be at most 2048 characters long and follows the same rules as on create.
2. **Send the headers in the same request.** A new hostname or port first removes every registered header, so whatever the new collector needs has to travel with the URL change. Entries in `headers` with a string value are set by name, and any request that sets a value must include `endpoint_url`, which this one does.
3. **Deal with `traces.endpoint_url`.** If the destination has one, the request must also set it, either to a URL with the new hostname and port or to `null`.

```bash
curl https://api.anthropic.com/v1/organizations/telemetry_destinations/$DESTINATION_ID \
    -H 'Content-Type: application/json' \
    -H 'anthropic-version: 2026-10-21' \
    -H "Authorization: Bearer $ANTHROPIC_API_KEY" \
    -d '{
      "endpoint_url": "https://otel-new.example.com",
      "headers": {"x-collector-token": "token-for-new-host"},
      "traces": {"endpoint_url": null}
    }'
```

The JSON body goes in `-d`, alongside the `Content-Type`, `anthropic-version` and `Authorization` headers shown. For this endpoint, `anthropic-version` and `anthropic-beta` are optional.

When only the path changes, for example from `https://otel.example.com/a` to `https://otel.example.com/b`, the registered headers stay in place and step 2 can be skipped. Step 3 also applies only to a change of hostname or port.